**Average grade per run, written to a spreadsheet. What am I missing?**

For hill-climbing a Claude-powered app (repeatedly running a fixed eval, reading failures and making changes), you are missing everything at the case level. The `/claude-api hillclimb` flow requires each eval run to persist four things for every case:

1. the full transcript
2. `model`
3. `usage`, meaning input, output and cache token counts
4. the grade dict

One aggregate number for the run does not satisfy that requirement. The loop depends on reading actual transcripts instead of pattern-matching on summary statistics, and an average gives you nothing to read. Keep the spreadsheet if it's handy, but have the runner save those four items per case.